Material certification, first article inspection and certificate of conformance are three of the quality clauses, or shipping requirements for suppliers, listed by the Claude for Manufacturing supplier-quote-request skill. Material certification obliges the supplier to supply mill certs traceable to the heat or lot. First article inspection obliges it to submit a full dimensional report on the first production part before running the balance. A certificate of conformance obliges it to ship with a signed statement of conformance per lot.